Assigning a role to every member of a team takes a repeated question whose count depends on the team's size. A Claude Code slash command can first ask for that size with the AskUserQuestion tool, then loop from 1 to N:

```markdown
Question: "What role for team member [number]?"
Header: "Role"
```

Each member's information is stored, and once all N are collected a single configuration file is generated from them. The command-development skill (plugin-dev plugin, anthropics/claude-plugins-official) names this approach "Iterative Collection" and lists it as Pattern 4 in its interactive-commands reference.